Code that assumes every response holds a tool call becomes unsafe once forcing is removed. Consider a Claude API integration on Claude Mythos 5.2, a model that rejects the forced `tool_choice` types `any` and `tool`. Its prompt can say "Use the get_weather tool to answer", yet that sentence states an expectation and guarantees nothing. The integration needs a check after each response and a retry when the tool went uncalled. This extra logic is the cost of switching to `{"type": "auto"}`, the `tool_choice` value that leaves the decision with Claude.